A development director has seen the lost-grant scenario Claude charted for her organization, with everything reduced evenly. She knows leadership would never cut fundraising in a year when it needs to replace income, and she wants to see who pays for protecting it.

The budget scenario chart in a Claude chat can come with follow-up buttons, such as one to hold fundraising flat and one to show a two-year taper. She can click the first or type the constraint:

```
Rerun Scenario A but hold fundraising at the current dollar amount. Show me where the extra cut goes and rewrite the one-liner.
```

Here Scenario A is the case in which the grant is lost. Claude keeps that one category fixed and redistributes the gap among the others, which shows where the pressure really lands.